**What happens to in-flight sessions if an operator pauses an agent?**

*Our ops team says they can pause agents on the self-hosted Claude Managed Agents server. I maintain the C# client and would like to know what breaks when they do.*

Two things change while the agent is paused. First, the status of its open sessions is an object instead of a string. The field is `Status` in C# and Go and `status` in other languages, and code that assumes a string has to handle both forms.

Second, new sessions, messages, and tool confirmations return a `400` error. If your client starts getting `400` responses for those calls on one agent, check whether that agent is paused before you suspect the request body.